**Interlinked mock data in the guided demo**

The mock data in the Python guided demo of Anthropic's Agent SDK workshop (`anthropics/agent-sdk-workshop`) is interlinked across its fictional companies. For example, the CPO departing Ironvane Freight Systems shows up in the hiring news of Tinplate Merchant Systems. Links of this kind give the demo's fact-checker sub-agent something real to verify. Sub-agents are the specialists that the agent delegates to once `ENABLE_SUBAGENTS` is on at Stage 2.